A language teacher in Lisbon considered a trial subscription to help with lesson slides. She wondered whether, as a European customer, she could back out of the contract after signing up.

The Claude Pro free trial offer on the page for Anthropic's webinar "Best Practices: Claude for Excel and Claude for PowerPoint" set out terms for people in the EU/EEA. They had the right to withdraw from the contract within 14 days of subscribing, without giving any reason. That right came with a condition. By starting the free trial and accessing Claude Pro, a user consented to immediate performance of the service. The user also acknowledged losing the right of withdrawal once they had fully accessed the digital content during the withdrawal period. The teacher therefore had a 14-day window, but fully accessing the content within it would have ended her right to withdraw. The offer expired April 1.